**Q: We want to roll Claude out across the company, but we don't have the expertise in-house. I assumed the Claude Marketplace was only software, so should I look somewhere else for people who can help?**

The Claude Marketplace offers people as well as software. Its "Scale with service partners" part lets an organization bring in certified experts to help implement and scale Claude. These experts are consulting partners and system integrators from the Claude Partner Network, and the marketplace describes their role as helping organizations build their AI strategy and successfully implement Claude. The software is in the other two parts of the marketplace, which cover plugins and Claude-powered agents and products.